The head of security at a regional retailer has four worries on his whiteboard. He cannot see how staff use Claude, he is unsure how large language models change his threat picture, he does not understand the protections around the models, and he has no method for judging a new model release.

Those four worries match the topics of "Claude in Production: Executive Briefings," a webinar series from Anthropic. Each briefing takes on one question that an organization faces when it puts AI models and agents into production. The questions are how to run the rollout with visibility into how Claude is used, how to think about cybersecurity in the new era of LLM models, how safeguards work, and how to evaluate the newest Claude models. Because every session handles a single question, he can match each item on his whiteboard to one briefing.